After a planning offsite, a legal operations manager is holding eight ideas from different departments, each involving AI. He wants to know how to put them through review without starting over eight times.

Anthropic's ai-governance-legal plugin, in the claude-for-legal repository, has a skill called use-case-triage that accepts either one proposal or a list. He types `/ai-governance-legal:use-case-triage` followed by a description of a single use case, or followed by "batch" to triage a list:

```
/ai-governance-legal:use-case-triage batch
```

The skill's argument hint reads "[describe the use case, or 'batch' to triage a list]". It is meant for requests phrased as "triage this use case", "can we use AI for X", "is this approved" and "what do we need to do to use AI for X". Each proposal is classified as approved, conditional or not approved.